A person who changes no settings in Claude Desktop does not start receiving the faster-arriving builds of the Latest release channel, because joining that stream of updates requires opting in. Anthropic's changelog entry of November 17, 2026, which introduced Latest, states which channel applies otherwise: the default remains Stable.